A regional library's agent, built on Claude Managed Agents, compiles reading lists for patrons. Its developer took a shortcut in Python and marks a turn as fine whenever the details field is empty:

```python
ok = stop_details is None
```

Half of the reasoning holds. Claude Managed Agents sets `stop_details` to `null` on every turn that wasn't refused, so a non-null value appears only on a refused turn. The reverse does not follow. A `null` value alone doesn't prove that the turn went through, because `stop_reason.type` can be the only sign of a refusal.

When the `session.status_idle` event arrives, the safer test looks at both fields:

```python
refused = stop_reason["type"] == "refusal" or (
    stop_details is not None and stop_details["type"] == "refusal"
)
```

The `is not None` guard keeps ordinary turns from raising an error.